Does a Claude API request need the code execution tool in its tool list so that Claude can filter web results before they land in the context window? It does not, because the API provisions the required code execution by itself whenever that filtering runs. Claude does the filtering inside the code execution environment. The behavior belongs to the web search and web fetch tools and is called dynamic filtering.